An administrator who wants to know how the install of an endpoint detection and response (EDR) sensor in Claude's virtual machine turned out can look in the organization's OpenTelemetry collector. Claude Desktop sends the install result there at every start of the virtual machine, not just the first one. The stream to read is `claude-desktop`, and the records on it that describe this result are called EDR install events.